# Privacy Triggers and AI Governance Triggers Compared

The launch-watcher agent in Anthropic's claude-for-legal Product Counsel Plugin scans Jira or Linear launch tickets for trigger keywords, meaning words that cause a ticket to be flagged for product counsel. Its file sorts them into two families.

| | Privacy triggers | AI governance triggers |
|---|---|---|
| Core terms | "new data", "collect", "tracking", "personal data", "PII", "user data" | "AI", "ML", "model", "LLM", "machine learning", "neural", "algorithm" |
| Further terms | "health", "medical", "HIPAA"; changes to "terms", "policy" or "agreement" | "generated", "generative", "synthesized", "recommendation", "prediction", "scoring", "classification", "fine-tun", "train", "embeddings" |
| Names | Third-party vendors not on the approved list | "GPT", "Claude", "Gemini", "Copilot"; vendors "OpenAI", "Anthropic", "Google AI", "Cohere", "Mistral" or similar |

Within the privacy family, age splits into two tracks. The words "under 13", "children" and "COPPA" trigger a children's privacy review. The words "teen", "minor", "13-17", "age-appropriate" and "student" trigger a teen / age-appropriate-design review, which the agent file calls a "different regime, different calibration".

Some AI terms depend on context. "Automated" or "auto-" counts when it is combined with a decision or action, and "personalized" or "intelligent" counts in feature descriptions.

The AI family also has prescribed wording. A ticket matching any AI governance trigger should carry this flag:

```
⚠️ AI component detected — needs AI governance triage before launch review.
```

That wording places AI governance triage ahead of the launch review. In the keyword lists, PII stands for personally identifiable information and LLM for large language model, while COPPA and HIPAA are US laws on children's online privacy and health information.